With the restored records corrected and any needed files copied, a Docker Compose deployment of self-hosted Claude Managed Agents still lacks its sandboxes. Bringing them back erases, permanently and even with idle cleanup off, the `/workspace` files of every session created since the backup. Stopped workers are started first. Then return to the first terminal, not the one configured for your client, and start the remainder of the stack:

```bash
docker compose up --build -d
```